**`saved-org-lock.json`**

`saved-org-lock.json` is the file to delete from Claude Desktop's application data directory to remove the block on other accounts from one device. That block comes from the Enterprise Admin Console's **Block other accounts after a member signs in** switch. The person at the device signs out of the organization, quits Claude Desktop, and then deletes the file. The removal may not last: the block returns if a user signs in to the organization on that device while the switch is on.